The Anthropic Directory is the catalog of directory connectors for Claude, which are MCP servers that Anthropic lists after review. It is independent of the open MCP Registry at `registry.modelcontextprotocol.io`, and it is also independent of the `modelcontextprotocol/servers` repository on GitHub. An entry in either of those places doesn't surface an MCP server in Claude. Only a listing in the Anthropic Directory makes a connector discoverable inside Claude, through browsing, search and Suggested Connectors, the feature that lets Claude recommend a relevant connector in a chat.